Each subject has its own pedagogy, so the right instructions must be picked before a lesson is drafted. Claude is directed to infer the subject from the teacher's prompt and earlier conversation and then open `references/math.md`, `references/ela.md`, `references/science.md` or `references/social_studies.md`. A genuinely ambiguous or multi-subject request becomes a question for the teacher in Step 1. This routing happens in Step 0 of `k12-lesson-plan-creation`, a skill in Anthropic's anthropics/k12-teacher-skills repository.